While tidying the settings of a self-hosted Claude Managed Agents server, an operator at an insurance claims software vendor decides to make two lists match. He has just added the company's login service so that agents can obtain OAuth tokens, and he plans to copy its token endpoint URL into `agent_identity.direct.audiences` as well.

He should leave it out. With workload authorization grants (beta), the server signs a grant, a short-lived JWT identifying an agent, and trades it at an authorization server for an access token. Each authorization server's token endpoint must stay out of `agent_identity.direct.audiences`, because an MCP server could offer an agent token at that endpoint as a grant.

The login service belongs in two other places: its entry under `agent_identity.wag.authorization_servers`, and its host and port, along with the token endpoint's host and port, under `mcp.allowed_hostnames`.